**Q: I'm setting up subagents in Claude Managed Agents. Do I pass the list of workers when I call `sessions.create()`, or add them to `tools[]`?**

Neither place is right. In Claude Managed Agents (beta, header `managed-agents-2026-04-01`), `multiagent` is a top-level field on the agent itself. The roster, meaning the set of agents your coordinator may delegate to, belongs in that field of the coordinator's config. It is not a `sessions.create()` parameter, and subagents are not entries in `tools[]`.

The order is therefore agent first, session second. When you want a different roster, update the coordinator agent, then start a session that references that agent. The coordinator is given its delegation tools automatically, so you have no tool definitions to write for this.